An AI answer can sound sure of itself, be neatly structured, and perhaps include citations, and the reader may still wonder whether to believe it. Claude Academy takes on exactly that doubt in its "How AI works" collection. The place to look is the "Learning the basics" part, where the question appears under the title "Can you trust what AI tells you?".